Dmitri's calendar reminds him to refresh the encryption keys that his operations team manages. One of them protects a Claude project, and his draft runbook says to make a brand-new key and point the project at it.

That step cannot work for a Claude API Workspace that uses a customer-managed encryption key (CMEK). The Workspace refers to its key configuration through `external_key_id`, an optional parameter of Create Workspace (`POST /v1/organizations/workspaces`) that requires CMEK to be enabled for the organization. The field is write-once, so an attached key can be neither detached nor replaced.

To rotate key material, Dmitri rotates the underlying key on his cloud KMS (key management service). The Workspace's `external_key_id` stays the same through the rotation. His corrected runbook has a rotation step in the cloud KMS and no step that swaps the ID on the Workspace.